**Q: My plan is to add a "Tool policy" rule to our MCP server so that people in Claude for Word lose the "Always allow" option but can keep using the tools. Will that work?**

It won't. The Claude for Microsoft 365 add-in can't apply tool rules, so it doesn't connect to an MCP server that has any tool policy rule in the Enterprise Admin Console. The rule's value makes no difference: even "allow" removes the whole server from the add-in. Members would lose the connector, and neither the add-in nor the console would say why. Take care when undoing such a rule, because Claude Desktop uses the same tool rules. Removing a rule lets a tool set to "blocked" run in both Claude Desktop and the add-in.